**I haven't given it any of my emails. I figure the Small Business plugin just takes a best guess at my tone, right?**

Its instructions say the opposite. When no writing sample from the owner exists, the `voice-profile.md` file in Anthropic's Small Business plugin tells Claude to say so plainly and to ask for three emails the owner was happy with. The instruction is blunt: "Do not guess." The file explains that a guessed voice produces exactly the generic copy the owner wanted to avoid, and that the first draft is where trust in the skill is won or lost. So the expected step is a request for samples.